**Is there a plugin for Claude that covers Slack, and is it only for people who write code?**

There is one, and it serves two audiences. The Slack plugin, listed in the claude.com plugin marketplace, offers Slack AI tools for both users and developers. People who work in Slack can interact with their workspace via the Slack MCP server, which is the component the plugin uses to reach that workspace. Developers get a second benefit: the plugin includes skills that they can use to develop Slack apps. So a non-programmer can use it for workspace interaction, while someone building a Slack app can draw on the skills.